Four tools make up the tool list of one hotel deals integration in the Claude marketplace. The pair whose names refer to a city is `get_rates_for_city` and `get_experiences_for_city`, while the pair whose names refer to a hotel is `get_rates_for_hotel` and `get_lowest_price_for_hotel`. All four belong to the integration listed under the name Super.com, whose tagline is "Compare hotels and find the lowest rate."